Claude Sonnet 5.5 defaults to `high` effort, the parameter that sets how much it thinks, calls tools and verifies its work. Dropping it to `medium` took its score on Anthropic's internal agentic-coding benchmark from 77.8% to 62.7% (1 attempt per task). On the SWE-bench Pro subset, `medium` scored about 7 points lower for about 59% of the cost per task (2 runs each). For long-horizon coding, re-running the failed tasks at higher effort turns this tradeoff back into a saving.